**I set a channel's instructions through the Claude Tag API, so they take priority over anything someone edits by hand, right? Yet one channel now shows different text.**

API writes have no special priority. Settings for Claude Tag, Claude's teammate role in Slack, can be changed in three places: the Claude Tag API (a beta for Claude Enterprise organizations), claude.ai, and Slack. Whichever change to a setting comes last is the one that holds, wherever it was made. If a colleague edited those instructions in claude.ai or Slack after your script ran, that edit replaced your value. It works in reverse too: a later API request overrides an earlier manual edit. Claude Tag read-only mode stops most manual changes if you want fewer of these collisions.